How hard should the model work when migrating a bank's old reporting scripts to a new data warehouse? A consultancy running this multi-day agent on Claude Fable 5.2 needs a setting it can justify to the client paying for tokens.

The effort parameter controls thinking depth, and the guidance for Claude Fable 5.2 is a ladder:

1. Begin at `high`. It is the API default, and most of the gain in capability is already present there.
2. Step up to `xhigh` for the hardest long-running coding and agentic work, where a gain has been measured. The consultancy can run its most tangled scripts at both levels and compare.
3. Reserve `max` for measuring the model's ceiling and for the rare task where time and tokens don't matter.

A billed migration with a deadline is not that rare task.